A developer works in a Claude API organization that is HIPAA-enabled and is building a staff scheduling assistant. To show what Claude is working on during long waits, he adds the `thinking-display-titles-2026-12-01` header in a shared request helper. Every call that goes through the helper starts failing with a 400 error.

The header belongs to thinking titles, the beta Messages API feature that streams short status lines while Claude thinks. Titles are not eligible for HIPAA readiness. In a HIPAA-enabled organization, any request carrying that header returns a 400 error, so the header itself is enough to trigger the failure.

The remedy has two parts. He removes the header from the helper, and he sets `thinking.display` to a value other than `"titles"`.